**Where the commerce-agents shopping agent keeps shared code**

One shopping agent definition runs three ways in Anthropic's anthropics/commerce-agents repository, so the parts common to all three paths need a single home. Two sibling directories carry the turn loops, and a third carries the server for the hosted path:

```
shopping-agent/runtime-messages-api/   turn loop
shopping-agent/runtime-agent-sdk/      turn loop
shopping-agent/managed-agents/         hosted path's server
```

Whatever those three paths share is kept in `shopping-agent/core`, whose Python package name is `shopping_agent`.